A process engineer is handed a job where the only geometry is the customer's own STEP file. She asks whether hours can be worked out from it at all, and what colleagues reading the paperwork will be told about its reliability.

They can be, after review. In the claude-for-manufacturing plugin, a geometry estimate is the internal description of a part that hours are derived from, and one read from a customer's STEP file has `origin` set to `customer_step`. The `quote-build` skill proceeds with such an estimate after Gate 3, the point at which the estimator rules on it. The caveat travels with the job: the internal sheet says that the STEP import, or the text read of the file where it was read as text, is unverified.